# Decision guide: does a project fit the Zoom Meeting SDK React Native wrapper?

The questions below apply the React Native setup guide from the Meeting SDK skill of the partner-built Zoom plugin, found in the GitHub repository anthropics/knowledge-work-plugins. They concern `@zoom/meetingsdk-react-native`, the package that the guide calls the wrapper.

**Is the app built with Expo?** If so, it is outside the support boundary, because the guide states that Expo is currently not supported.

**Which React Native release does the app use?** Support is currently documented up to `0.75.4`. A project at or below that ceiling does not exceed it, while a project on a newer release is beyond what the documentation currently covers.

**Is the wrapper older than `6.4.5`?** For those earlier versions, the guide relays a note from the docs that manual placement of the native SDK may be required. It attaches that note only to versions before `6.4.5`.

**Do the wrapper and the native SDK match?** The native iOS/Android Meeting SDK artifacts are not bundled with the wrapper for all workflows, according to the guide, so installing the wrapper does not always supply them. Its instruction, given without a version condition, is to keep wrapper and native Meeting SDK versions aligned.

As an illustration, consider a non-Expo app on React Native `0.75.4` that uses a wrapper release earlier than `6.4.5`. It passes the first two questions. Its developers may need to place the native SDK by hand, and they should confirm that the native version is aligned with the wrapper version.